"Core MCP features" is a section of the Claude Academy course "Model Context Protocol: Advanced Topics", where MCP stands for Model Context Protocol. It covers three topics: sampling, log and progress notifications, and roots. Every topic gets a walkthrough lesson directly after it, so the section reads in this order: "Sampling", "Sampling walkthrough", "Log and progress notifications", "Notifications walkthrough", "Roots", and "Roots walkthrough".